**Plan mode in Claude Code (Shift+Tab)**

Plan mode is the Claude Code mode in which Claude describes the changes it intends to make and presents them for your approval before executing them. Press **Shift+Tab** to enter it. The plan comes ahead of the edit, so you can read it while the files are still untouched. Combined with normal diff review, plan mode means that nothing is applied that the engineer has not inspected, which is the same standard as any pull request.